**Size, tab, path**

Each row pairs a readable size like `1.5K` with a location, separated by one tab. Hidden items that begin with a dot stay out, as does `node_modules`, and depth stops at 2 levels. In JSON the result can look like this:

```json
{
  "type": "tool_result",
  "tool_use_id": "toolu_01C4D5E6F7G8H9I0J1K2L3M4",
  "content": "Here're the files and directories up to 2 levels deep in /memories, excluding hidden items and node_modules:\n4.0K\t/memories\n1.5K\t/memories/customer_service_guidelines.xml\n2.0K\t/memories/refund_policies.xml"
}
```

This is the recommended reply when the Claude API memory tool's `view` command targets a directory.